Any MCP server in a given category works with Anthropic's product-management plugin, even though its `.mcp.json` file comes with particular servers pre-configured. The reason is that workflows are written around categories such as design, product analytics and project tracker instead of around named products. The plugin's CONNECTORS.md file, in the anthropics/knowledge-work-plugins repository, uses the term "tool-agnostic" for this property of plugins.